To check what an autonomous coding agent does with its tools, riv2025-long-horizon-coding-agent-demo, an archived Anthropic repository, routes all Claude SDK tool calls through hooks of two kinds, `PreToolUse` and `PostToolUse`. File operations are handled by `universal_path_security_hook`, and bash commands by `bash_security_hook`. According to the project's onboarding guide, no other code path can bypass these checks, which together form the only enforcement layer. The guide calls the design hook-based security, and the hooks are defined in `src/security.py`.